Ingrid runs unattended overnight jobs with Claude Code from a site with an unreliable connection. She set `CLAUDE_CODE_MAX_RETRIES` to 60 so the jobs would outlast short failures, yet they still gave up long before sixty attempts.

She had run into a cap of 15 on `CLAUDE_CODE_MAX_RETRIES`. The environment variable that addresses it is `CLAUDE_CODE_RETRY_WATCHDOG`, which Claude Code 2.1.199 (July 2, 2026) changed in two ways. It raised the default retry count for non-capacity transient errors to 300, and it lifted the cap of 15 on `CLAUDE_CODE_MAX_RETRIES`.

With `CLAUDE_CODE_RETRY_WATCHDOG` set in the job's environment, Ingrid's value of 60 is no longer held to 15. Both effects depended on that variable, and the default of 300 was stated for transient errors that are not capacity errors.